Checking how a single OpenTelemetry destination is configured in the Claude API, whether it is enabled or disabled, and how its most recent deliveries went takes one request. The beta operation for this is "Retrieve a Telemetry Destination". It identifies the destination by `destination_id` in the path and uses the GET method:

```
GET /v1/organizations/telemetry_destinations/{destination_id}
```